Delivering high-value action items to the product team was the goal Justin Dorfman named when asked what came next for Sourcegraph. "This will improve the chat-oriented programming experience for Sourcegraph customers," he said in Anthropic's case study. The company intended at the time to extend Claude for Work across more teams and workflows, look into new AI capabilities and deepen its partnership with Anthropic. The model whose limits Dorfman looked forward to pushing was Claude 3.5 Sonnet.